A finance analyst newly moved into procurement keeps seeing an abbreviation in her IT team's notes about the company's AI desktop app. She asks what it means and who decides where the model's requests are processed.

The abbreviation is 3P, short for third-party. Claude Desktop on third-party (3P) routes model inference, the step where a request is sent to the model and an answer comes back, through a provider that the organization itself configures. Her company makes that choice through the `inferenceProvider` setting. As of Anthropic's December 10, 2026 changelog, the choices include two new ones: setting it to `anthropicAws` selects Claude Platform on AWS, and `anthropicGoogleCloud` selects Claude Models on Google Cloud (Anthropic managed). Both new providers need Claude Desktop version 19.9903.0 or later.